**Q: My setup checklist for Claude Platform on AWS has a step that says "choose workspace geo before launching Claude Managed Agents sessions." How do I complete it?**

**A:** Drop that step, since there is nothing to choose. Workspace geo, the data residency setting for where data is stored at rest and where endpoint processing occurs, is not configurable on Claude Platform on AWS. Claude Managed Agents sessions on that platform run with an effective workspace geo of `"us"`, which is also the only workspace geo currently available.

Inference geo is a separate setting that controls where the model itself runs. The `inference_geo` parameter is available on Claude Platform on AWS for Claude 4.6 and later models, with `"us"` and `"global"` as its values.